**Q: Which `prefix_mismatch_behavior` value belongs in a production Claude Fable 5.2 deployment, and what should my dashboards watch?**

This setting decides what happens when a `thinking` block no longer matches the `system` prompt, `tools` or messages that preceded it. You have two choices:

- `"error"` is the default. The request fails with a 400 error, which suits you when a mismatch can only be a bug in your code. Monitor those 400 errors.
- `"drop_block"` removes the affected blocks and continues without that reasoning. It needs the `thinking-binding-controls-2026-08-01` beta header. Monitor the `input_transformations` entries.

Use `"drop_block"` only as a stopgap while you fix the history edits that cause the mismatches. It isn't a long-term setting on Claude Fable 5.2, because dropping blocks can raise output tokens.